A trait that callers implement in the `anthropic` Rust crate can grow in one way only: it gains methods that have a default body that is safe to fall back on. The CLAUDE.md of anthropics/anthropic-sdk-rust gives the reason, which is that existing wrappers do not forward the new methods. The same rule says that a new transport capability goes through `send`.